Fatima, an engineering manager at an event ticketing company, is reviewing a proposal to let Claude handle booking problems by choosing its own steps and tools. The proposal lists only benefits, and she wants the downsides written in.

The design is an agent, the largest of the three ways to build a feature on Claude Platform, after a single request and a workflow whose order the code sets. Fatima adds four points. An agent costs more. Its mistakes can build on each other. The freedom to choose that makes it useful also makes it harder to test. And because it may run for many steps, the team needs some trust in its decisions.

She asks the authors to show that the booking task is open-ended, meaning its steps can't be written down ahead of time, before she approves an agent.